**We already have a commitment with Anthropic. I heard it can go toward buying Cyera. True?**

Yes, that is right. Cyera, an AI Security Platform powered by Claude, is available through the Claude Marketplace, and its listing states that customers with an existing Anthropic commitment can apply it to the purchase there. The condition is that the commitment already exists. For working out how to proceed, the listing invites buyers to contact the team to find the right path for their organization.